**Why did the Remote Control confirmation ignore my keypress when I switched back to the terminal?**

*I tabbed away while Claude Code was showing the Remote Control confirmation. When I came back and hit a key right away, nothing happened. Is it a bug?*

It is intentional. Claude Code 2.1.281, released September 23, 2026, improved the Remote Control confirmation so that its options were briefly inactive again after the terminal window regained focus. The purpose was to keep a key pressed while switching back from answering the confirmation by accident.

The inactive period is brief. Wait a moment after the terminal window has focus, then choose your option.